Claude's PDF support is available as a stable feature on seven platforms. They are the Claude API, Amazon Bedrock, Amazon Bedrock (bedrock-runtime), Claude Platform on AWS, Claude Models on Google Cloud (Anthropic managed), Claude Models on Google Cloud (Google managed), and Microsoft Foundry. Four of them carry a condition. The two Bedrock entries and Google-managed Google Cloud take base64 sources only, while Foundry accepts `file_id` sources (references to Files API uploads) only with a Hosted on Anthropic deployment.